A regional sales manager at a furniture distributor wants to know how last quarter went in her territory. She doesn't write queries, and she has already lost twenty minutes clicking through dashboards that almost answer her question. Her company keeps its analytics in Sisense.

Sisense MCP, a connector listed in the Claude marketplace, addresses this case. It connects Claude to an organization's Sisense analytics, so she can type her question in plain language and get an answer from governed company data. No query language is needed, and she doesn't have to find the right dashboard first. The answer is grounded in the models that her company's data team maintains. To use it she needs a Sisense account on an instance with Sisense Intelligence (Cloud-Linked Features) enabled, and access to the data she is asking about.